The `ad-account-audit` skill is part of the Supermetrics Ads & Marketing Analytics plugin in the Claude marketplace. It carries out a one-off review of a single advertising account through Supermetrics. That account can be on Google Ads, Meta Ads, Microsoft Advertising, LinkedIn Ads, TikTok Ads or Snapchat. The skill ranks its findings by severity, with tracking among the areas it covers.